A research coordinator has a completed valuation in hand and is planning the rest of a first report on a company. He needs to know what happens to this work next and what depends on it.

In the initiating-coverage skill from Anthropic's anthropics/financial-services repository, the Task 3 valuation feeds two later tasks. Task 4 (Charts) uses it to create sensitivity heatmaps for the discounted cash flow (DCF) model, the valuation football field (a chart showing each method's low-to-high range), and scenario comparison charts. Task 5 (Report Assembly) integrates the valuation analysis into the final report. The price target and recommendation from Task 3 are the foundation of the final investment recommendation in the equity research report, so the coordinator should treat both the charts and the assembled report as dependent on the valuation.